**A successful memory edit that was later overwritten**

An agent in a Claude Managed Agents (beta) self-hosted sandbox may get a success result from `write` or `edit` on a memory file and later find the store's content in its place. The worker's log holds a warning, but the agent is sent no error. The cause is a remote change to the same file since the previous sync. Recovery means reading the file afresh and redoing the change. The rule at work is that `EnvironmentWorker` resolves sync conflicts in favor of the store.